**Q: I'm a regular employee and my company uses UKG. Can I just sign up for UKG Bryte in Claude myself, or does someone else have to get us in?**

UKG Bryte, the plugin that brings UKG HR and workforce data into Claude, is in Beta Early Access. The people who can apply for access are UKG customer administrators. For an employee who wants to use it, the practical step is to talk to whoever administers UKG at the company, since that administrator can apply. With access in place, the plugin works through each user's own UKG sign-in and shows only what that user's UKG permissions allow.